**When Claude Code's safety review decides**

During a GitHub Actions run, Claude Code may attempt a tool call that requires permission and falls outside the tools the workflow step has allowed. In the anthropics/claude-code repository, the outcome rests on Claude Code's safety review: the call goes ahead only when the review passes it. The repository's `CLAUDE.md` describes this as the behavior of auto permission mode, which a step turns on by passing `--permission-mode auto` in the `claude_args` of the Claude Code action.